Ravi manages a warehouse operations team. A Slack thread in his public channel, with Claude participating, has turned up a labeling problem that the shipping group should handle. He belongs to the public `#shipping` channel, but that group has never used Claude and it isn't in their member list.

The `!fork` command in Claude Tag, Anthropic's Claude for Slack, continues a thread in another channel only when both the person and Claude are members there. So Ravi does one step first. In `#shipping` he runs:

```text
/invite @Claude
```

Then he returns to the original thread and forks it, picking the channel from Slack's `#` autocomplete:

```text
@Claude !fork #shipping outline a fix for the label mismatch
```

With Claude now in `#shipping`, it can post the new thread there and start on Ravi's prompt.